**`credential_already_exists` (Claude Tag API)**

`credential_already_exists` is a status `409` error in the Claude Tag API (beta, Claude Enterprise organizations only). The Bundle already holds a credential with the same hosts and path prefixes, and `error.details.credential_id` gives its ID.

```text
another credential of the bundle has the same allowed_hosts and path_prefixes
```

If you resent a request to add a credential, the existing one is usually what your first request added, and nothing more is needed. In any other case, read the credential before changing it. It might hold someone else's secret, which you can't restore.